**Rebuild what could be compromised** is step one of setting up the replacement for a compromised MCP tunnel in Claude Enterprise. Any cluster or host that could be compromised is rebuilt or replaced. Step two is choosing your files, meaning new ones or the Helm values or `.env` that you keep. Step three is following the Helm setup or the Docker Compose setup.